Picture a platform where one user submits a single high-risk query and another submits many medium-risk ones. The operator wants the first query blocked automatically and the second user flagged for a human reviewer. A two-way verdict from Claude does not separate these cases by degree. The way to tune how aggressive moderation is on the Claude API is to replace binary classification with multiple categories that represent risk levels.